**Q: I've built retrieval systems for years, and my guess is that Claude 2.1's hesitation over planted sentences was a side effect of accuracy training. Did Anthropic see it that way?**

Yes, that matches Anthropic's stated belief in its December 2023 article "Long context prompting for Claude 2.1." Claude 2.1 was trained on a mix of data aimed at reducing inaccuracies. That mix included not answering a question from a document when the document lacks enough information to justify the answer. Anthropic believed that such data, whether general or task-specific, made Claude 2.1 less likely to answer questions based on an out-of-place sentence embedded in a broader context. Anthropic presented this explanation as something it believed.